**The connector redirect URI for Claude for M365**

`https://pivot.claude.ai/auth/gateway-callback` is the redirect URI for connector OAuth sign-in in the Claude for M365 Office add-ins deployed through Amazon Bedrock, Google Cloud Vertex AI, Microsoft Foundry, or an LLM gateway. A connector is a remote MCP server. For each one that offers a "Connect" button, the authorization server has to accept this URI.